**Long outputs from a model tuned for speed and volume**

An application that needs up to 128k output tokens and a context window of 1M tokens, while serving many requests where latency matters, matches the model that Anthropic launched on October 7, 2026. At launch it was Anthropic's most capable model tuned for that kind of work. It is Claude Haiku 5.5, requested with the ID `claude-haiku-5-5`. Recount tokens when adopting it, because identical text yields more tokens under its tokenizer, and test any Claude Haiku 4.5 code, which can break.